**Diversity metric alongside a pairwise judge**

A diversity metric, either programmatic or computed at the level of the whole eval set, should be paired with a pairwise judge when a Claude app is at risk of cross-case mode collapse, meaning that every output converges on one style. The judge looks at one case at a time and picks the better of two outputs, so by its structure it cannot see that convergence. Each collapsed output can still be scored "better than baseline."